**Which Claude Code hook events ignore exit code 2 or send my stderr somewhere I won't see it?**

These events can't block, and each handles the hook's result in its own way:

* `StopFailure` and `Interrupt`: output and exit code are ignored, except for the `terminalSequence` JSON field.
* `Notification` and `Setup`: exit code and stderr are ignored.
* `InstructionsLoaded`: the exit code is ignored.
* `DirectoryAdded`: on exit 2, stderr goes to the debug log, since the directory is already added.
* `MessageDisplay`: on exit 2, the original text is displayed.

If a `DirectoryAdded` hook seems silent, check the debug log for its stderr.